An agent built on Claude often learns something from a tool result that should change its course. A stock lookup might reveal climbing sales, for example, which makes an estimate based on average sales too low. For the agent to revise its approach midway, Claude needs the chance to reason after the tool returns and before its next call or final reply. The Claude Platform name for this reasoning between tool calls is interleaved thinking.